Exceptions to chase, renewal dates and figures that feed a model are the kinds of answers a document workflow exists to produce. One listing in the Claude marketplace says users can get them with every item traced back to its originating page, by asking something like "which invoices weren't approved last week, and why". The listing is Kolena's, and the questions come after the user has built a Kolena Agent, which is a repeated document review turned into rules.